**Deciding which infrastructure runs Claude inference in Foundry**

A customer who connects Claude Desktop on 3P (third-party provider mode) to Microsoft Foundry has to decide whether inference runs on Azure infrastructure or on Anthropic's own. The decision is made in Microsoft Foundry, at the point of configuring the model deployment. Foundry labels the two choices Hosted on Azure and Hosted on Anthropic.